**Q: I came across something called Niteshift in the Claude Marketplace. What is it, and who is it meant for?**

Niteshift appears in the Claude Marketplace under the label "Agent Cloud Platform" and is marked as powered by Claude. The company calls its product a cloud agent platform, and also describes it as "the cloud development stack built for every coding agent." Its stated audience is fast-moving AI-native teams that want to increase their product velocity. The capabilities that Niteshift lists cover four areas: verified changes from agents, automation of routine engineering work, orchestration of multiple agents across dev environments, and a standardized dev environment shared by a whole team.